# Events in the Zoom Video SDK for Web

The Zoom Video SDK for Web, used to build custom video applications in the browser, is event-driven. The partner-built Zoom plugin in Anthropic's knowledge-work-plugins repository includes a web reference that says an app must subscribe, through `client.on()`, to five events. `user-added` fires when a participant joins and `user-removed` when one leaves. `user-updated` reports a change of participant state, such as mute or video. `peer-video-state-change` announces that another participant's video turned on or off. `connection-change` reports the connection through `payload.state`, whose values include 'Connected', 'Closed' and 'Reconnecting'.

The peer video event is the one the reference marks as critical. Its payload holds an `action`, either 'Start' or 'Stop', and a `userId`. For 'Start', the app awaits `stream.attachVideo(userId, VideoQuality.Video_360P)` and appends the element it returns to a container; otherwise it awaits `stream.detachVideo(userId)`. A departure reported by `user-removed` is cleaned up with `stream.detachVideo(payload.userId)`.

Incoming screen shares follow the same listen-and-react shape through another event, `active-share-change`. An 'Active' state leads, after a short pause so the DOM element exists (100 ms in the plugin's example), to `stream.startShareView(element, payload.userId)`. An 'Inactive' state leads to `stream.stopShareView()`.

Listeners should always be removed when their component unmounts. In React, the subscription and its removal sit together in one effect:

```javascript
useEffect(() => {
  const handler = (payload) => { /* ... */ };
  client.on('peer-video-state-change', handler);

  return () => {
    client.off('peer-video-state-change', handler);
  };
}, [client]);
```

The effect depends on `[client]`, and its cleanup function passes the same `handler` to `client.off`.